If you suspect a problem in your Claude Code installation, your settings, an extension, or a `CLAUDE.md` file, a bundled skill can diagnose it and propose fixes. Claude applies those fixes once you have confirmed them. Run the skill as `/doctor`, or as `/checkup`, which is an alias. For an audit of your instructions in place of the setup checkup, type `/doctor prompt-audit`, optionally with a path, on v2.1.283 or later.